**Q: In the claude-quickstarts Cloudflare Containers demo, who decides when a runner goes away: Cloudflare, the Durable Object, or the `ant` CLI?**

The demo splits the job. The `ant` CLI owns the idle policy: `--max-idle 60s` counts from a `session.status_idle` event with `stop_reason: end_turn`, and any other event resets the clock. The container's lifetime belongs to `SandboxContainer` in `src/container.ts`, a Cloudflare Durable Object keyed by session ID that owns one container. It streams the session's status in order to renew Cloudflare's `sleepAfter`, so that Cloudflare does not reclaim the VM while `ant beta:worker run` is still live inside it.